Every experiment, in Anthropic's phrasing, carries a "toil tax." The product that Anthropic offers as its answer to that tax is an application intended to serve every digital step of life science, and its name is Claude Science. Anthropic's product guide for the application lists Claude Science as being in beta.